**Constraints that hold in every round of eval-driven improvement**

Adding eval cases mid-run, raising the spending limit unannounced, or opening a held-out test transcript are all off the table while iterating on a Claude-powered app. Changes to the budget or the eval set need the app owner's agreement, and transcript reading is confined to the train split. These two constraints admit no exceptions across the cycle of analyzing results, applying a change, running the eval and recording the outcome. That analyze, apply, run, record cycle is one round of the eval hill-climbing loop.